**What to do when Claude Tag admin settings won't load**

A reload or a click on **Retry** is usually enough when the settings or lists at `claude.ai/admin-settings/claude-tag` fail to appear. An error that survives several reloads is a reason to look at `status.anthropic.com` for an active incident and make another attempt a few minutes later. Should the problem go on while no incident is posted, reach Anthropic support at `support.claude.com` and include the time it happened. This sequence applies to the Claude Tag errors "Couldn't load Slack scopes" and "Couldn't load Claude's access".